The `files[]` field carries a plugin's content in the `multipart/form-data` body of `POST /v1/organizations/plugins`, which the Plugins API offers to Claude Enterprise organizations. It has two forms. The first is one archive, either `.zip` or `.plugin`. The second is one part for each file, where the part's file name gives the file's path inside the plugin, as in `.claude-plugin/plugin.json`. Naming the manifest's part just `plugin.json` means the manifest is not found. When a client has no way to set a file's path, use the single-archive form.